**Check where the authorization server lives first**

Where does the OAuth authorization server for your MCP server run, and does its allowlist let Anthropic's source addresses through? Ask before adding a connector for a Claude Enterprise MCP tunnel. An internal location or an allowlist that blocks Anthropic can change the procedure. No tunnel route leads to setting up OAuth sign-in, a route lacking split metadata leads to the **Tunnel OAuth configuration**, and a route with split metadata leads to the standard steps after an `authorization_servers` check.